# Comparison: the widest and narrowest advisors in the Claude advisor tool

The advisor tool (type `advisor_20260301`) is a beta feature on the Claude API, Claude Platform on AWS and Claude Models on Google Cloud (Anthropic managed). It pairs an executor model, which generates most of the output, with an advisor model that supplies strategic guidance. Its compatibility lists cover 18 executors, and advisors differ greatly in how many of them they can serve.

| Advisor | Executors that accept it |
| --- | --- |
| `claude-mythos-5-2`, `claude-fable-5-2` | All listed executors |
| `claude-mythos-5-1`, `claude-fable-5-1` | All except Fable 5.2 and Mythos 5.2 |
| `claude-opus-4-6` | Opus 4.6, Sonnet 4.6, Haiku 4.5 |
| `claude-sonnet-4-6` | Sonnet 4.6, Haiku 4.5 |

The two ends of the table mirror each other. Claude Fable 5.2 and Claude Mythos 5.2 can advise anything on the lists, but when one of them is the executor the choice shrinks to two advisors, `claude-mythos-5-2` or `claude-fable-5-2`. Even the 5.1 versions of Mythos and Fable are excluded there. Claude Sonnet 4.6 is the opposite case, with 17 advisors available to it as an executor and only two executors that take its advice.

Each model in the table appears among its own accepted advisors. That pattern extends across the lists, so Claude Opus 4.6 can be advised by `claude-opus-4-6` and Claude Sonnet 5.6 by `claude-sonnet-5-6`. Claude Haiku 4.5 is the single executor that cannot be paired with itself.

For an agent whose executor may change, a 5.1 Mythos or Fable advisor stays valid until the executor becomes Fable 5.2 or Mythos 5.2. An Opus 4.6 advisor stops being valid as soon as the executor leaves its three supported models.